The Anthropic Ruby SDK is distributed as the `anthropic` gem and runs on Ruby 3.2.0 or higher. Bundler adds it to an application's `Gemfile`:

```bash
bundle add anthropic
```

Types and docstrings come with the gem in three forms: YARD, RBS and RBI. Its Claude API requests go over `net/http` from the Ruby standard library, and the `connection_pool` gem provides connection pooling.